"Have everyone log in again about once a month," the operations director of a furniture retailer tells Lena, who is an Owner of the company's Claude Enterprise organization. Lena wonders what number to set.

The setting for this is Shortened session length, Claude's cap on how long any user's session can last. In an Enterprise organization the duration is chosen from a dropdown with four values: 1 day, 7 days, 14 days, or 28 days. The longest, 28 days, is the nearest match to the director's request.

Lena locates the Security section, clicks "Enable" next to Shortened session length, selects 28 days, and confirms with "Enable." Owners, Primary Owners, and members with a custom role that has Identity & Access set to "Can manage" can do the same. Console accounts offer a different list: 1, 3, or 7 days.